With mid-conversation tool changes, a Claude Platform application can offer a tool or withdraw one partway through a conversation. The tools array in the request is left exactly as it was. Because that array is not edited, the cached prefix, which prompt caching reuses from a recent request to lower cost and processing time, stays valid after the set of available tools changes.